**Q: Can someone give me a copy-paste curl for listing org rate limits on the Claude API? Is the version header mandatory?**

Send a GET request to `/v1/organizations/rate_limits` on `api.anthropic.com`, with your API key as a bearer token in the `Authorization` header:

```bash
curl https://api.anthropic.com/v1/organizations/rate_limits \
    -H 'anthropic-version: 2026-10-21' \
    -H "Authorization: Bearer $ANTHROPIC_API_KEY"
```

The command reads the key from the `ANTHROPIC_API_KEY` environment variable. For this endpoint the `anthropic-version` header is optional; the call above includes it with the value `2026-10-21`. Since no `limit` parameter is set, the response holds all of your organization's Messages API rate-limit entries in a single page.